**Reading Search Console performance with the Automations.app plugin**

Google Search Console – Automations.app is a plugin listed in the Claude marketplace on claude.com. Its listing describes 12 read-only Search Console skills, covering SEO (search engine optimization) reporting, click-drop diagnosis, CTR opportunities, URL inspection, indexing and sitemaps. CTR stands for click-through rate, the share of impressions in search results that lead to a click. Three of the skills deal with measuring and explaining overall performance.

The first of these, `gsc-performance-baseline`, produces a summary. It reports four Search Console measures (clicks, impressions, CTR and average position) and sets them out over comparable periods. Its input is either a Performance export or an authorized report.

A second skill, `gsc-click-drop-diagnosis`, is meant for the case where numbers have fallen. It investigates a decline in Google Search clicks or impressions, and the listing names what the investigation takes in: post-migration changes, demand, rankings, CTR and coverage changes.

The third, `gsc-device-country-segments`, breaks performance into parts by comparing it across device, country and locale. The listing states two errors that this comparison avoids. One is misreading traffic-mix shifts, meaning changes in how traffic is divided among segments. The other is inferring language from country.

Each skill therefore answers a different question about the same kind of data: what the figures were over comparable periods, why clicks or impressions declined, and how results differ between devices, countries and locales.